Yusuf builds mobile apps at an agency that runs Claude Code through Amazon Bedrock. In his model menu, one row reads `Sonnet 4.5` while another is a long string starting with `arn:`, and he wonders whether something is misconfigured.

On third-party providers, the `/model` picker shows a pinned model by name only when Claude Code recognizes the ID. Recognized means the exact ID of a model Claude Code knows, in its Anthropic API, provider, or gateway form, with or without the `[1m]` suffix. Pinning `us.anthropic.claude-sonnet-4-5-20250929-v1:0` produces the row `Sonnet 4.5`, and the row's default description includes the pinned ID.

Any other ID, such as an application inference profile ARN or a model version Claude Code doesn't know, appears as the raw ID. A `modelOverrides` entry mapping a model to that ID makes the name appear, except on Microsoft Foundry, where pinned IDs are never recognized.